**Q: How can I tell whether my developers are actually getting anything out of Claude Code? Is there some reporting for admins?**

There is. Usage analytics was one of the admin controls Anthropic announced for Claude business plans on August 20, 2025. It lets admins view analytics for Claude Code, Anthropic's coding agent, in Claude. The metrics Anthropic named include lines of code accepted, suggestion accept rate and usage patterns. Claude Code usage analytics are included in both the Team plan and the Enterprise plan, alongside granular spend caps and self-serve seat management.